**The `anthropic-beta` header**

The `anthropic-beta` HTTP header turns on beta features in a Claude API request. Betas are experimental features and new model capabilities that have not yet become part of the standard API. The header's value is the exact beta name given in the feature's own documentation. In the Claude client SDKs, the `betas` parameter does the same job: it accepts beta names so that the developer doesn't write the header by hand.